**Has Anthropic tested whether Opus 5.5 makes up numbers or quotes in research reports?**

Yes, in an internal research test that Anthropic reported on November 12, 2026. Claude Opus 5.5 wrote reports on a company's quarterly performance using only a saved snapshot of the web, and the company's earnings release was hard to locate in that snapshot. An automated grader then checked every figure and quote against the snapshot's pages. The pass condition was strict: one invented figure or quote failed the whole report. Across effort settings, 16 of Opus 5.5's 18 reports passed, so two did not. Anthropic cited this result as evidence that Opus 5.5 is careful with figures and sources.